Most production applications need predictable, reliable behavior, and in a Claude application that comes from laying out the calls to Claude in advance, which is a workflow. Other scenarios have no exact solution path that can be fixed beforehand and call for flexibility instead. For those, Claude is given tools and makes its own plan, which is an agent.